# Reading a run log from an async tools session, line by line

The log below was written by a Python SDK program that drives a Claude Managed Agents session created with async tools, the setting that lets the agent continue while tool calls are open.

```text
1  marked 2 earlier idles as seen
2  sent user.message
3  stream open, history listed
4  agent: Starting the migration check.
5  Session error: ...
6  idle: requires_action
7  stream closed, reconnecting
8  Stopped early: ...
```

**Lines 1 and 2.** The program replays history, where an old idle would look like the end of the new turn. Before sending its message, it adds every ID from `client.beta.sessions.events.list(session.id, types=["session.status_idle"])` to its set of seen events.

**Line 3.** A stream carries only events that occur after it opens. The program therefore lists history inside `with client.beta.sessions.events.stream(session.id) as stream:` and keeps the events whose `processed_at` is set.

**Lines 4 and 5.** Neither line ends anything. The `text` blocks of an `agent.message` are printed, and so is `event.error.message` from a `session.error`. Scripts the agent started can stay open after an error, so reading continues.

**Line 6.** A `session.status_idle` event with `stop_reason.type` of `requires_action` also means keep reading.

**Line 7.** The stream closed before the turn ended, which the server can do without an error after several quiet minutes. The program calls `time.sleep(1)` and connects again. An `anthropic.APIError` is handled the same way unless `getattr(error, "status_code", None) in (400, 401, 403, 404)`, in which case it is raised.

**Line 8.** An idle arrived with a different stop reason, and that finishes the turn, as `session.status_terminated` would. This idle had `stop_details`, so the program printed `stop_details.type`, the field that reports an early stop such as a refusal.